The Slop Test in the outreach-composer skill of Anthropic's small-business plugin names five structural tells, meaning features of an email's shape that mark it as machine-written. They are three neat parallel bullets, a sentence that restates the previous one, every paragraph the same length, em dashes everywhere, and a closing that summarizes what was just said. The file reasons that real people write one thing or a messy list, don't pad, produce "lumpy" writing, and use commas and periods.